**The DNS TXT record for Linked billing: validity and renewal**

The DNS TXT record that proves a Linked billing app's domain works for 30 days, counted from when the Claude Console first displays it. Until it expires, the Console hands back the same record. If the domain still reads **Not proven**, close the dialog box, then later publish again or repeat the edit to the live app. When **Check** says the record has expired, click **Get a new record** and add the replacement. Linked billing is part of the Claude Platform OAuth beta.